Some expense entries that freelancers type into a Ruby bookkeeping app include an explanation, and many are only an amount. The developer wants Claude to return records in which the number is always present and the explanation may be missing, without writing JSON Schema by hand.

Structured outputs, a stable Claude Platform feature that fits Claude's reply to a schema, lets the Claude Ruby SDK take that schema from a class. The class inherits from `Anthropic::BaseModel`, and each field is declared with `required` or `optional`, followed by its name and type:

```ruby
class Expense < Anthropic::BaseModel
  required :value, Float
  optional :reason, String
end
```

`required :value, Float` declares the mandatory amount, and `optional :reason, String` declares the note that can be left out. The class is passed to `client.messages.create` as `output_config: { format: Expense }`, with a supported model such as `Anthropic::Model::CLAUDE_OPUS_5_6`.